A children's book artist understands ideas best when he sees someone work through them. He has followed the separate steps for deciding where AI belongs in creative work, but he has not seen them joined up on one person's actual projects.

The video in the "Putting It All Together" lesson of Claude Academy's AI Fluency for Creative Work course gives him that worked example. Over 12 minutes it demonstrates the course's full analytical flow using one illustrator's work and workflows. He can watch the reasoning move from articulating a practice, to analyzing the work using the course's lenses, to applying Delegation and Diligence. The illustrator's different pieces of work end at different outcomes. After watching, he repeats the reasoning on his own books and records the results in the lesson's exercise, "Your Personal AI Use Policy."